**How to upload files with the Anthropic Go SDK**

Multipart file parameters in the Go SDK for the Claude API have the type `io.Reader`. Whatever the reader yields becomes a part of the multipart form, and that part carries a file name and a content type.

**Step 1: Know the defaults.** The SDK derives both values from methods on the reader.

- The content type is `application/octet-stream`, unless the reader defines `ContentType()`.
- The file name is empty, unless the reader defines `Filename()` or `Name()`.

A file obtained from `os.Open()` does have `Name()`. The SDK keeps only what follows the final `/` in the path, so `/path/to/file.json` is sent as `file.json`.

**Step 2: Set the values yourself when the defaults do not fit.** The helper `anthropic.File()` takes three arguments in order: the reader, a file name and a content type.

```go
file, err := os.Open("/path/to/file.json")
if err != nil {
	panic(err)
}
defer file.Close()

fileMetadata, err := client.Files.Upload(context.TODO(), anthropic.FileUploadParams{
	File: anthropic.File(file, "custom-name.json", "application/json"),
})
if err != nil {
	panic(err)
}
fmt.Println(fileMetadata.ID)
```

This upload is labeled `custom-name.json` with the type `application/json`, regardless of the name on disk.

**Step 3: Upload from memory the same way.** Content does not need to exist on the filesystem, since the helper wraps any reader:

```go
fileMetadata, err = client.Files.Upload(context.TODO(), anthropic.FileUploadParams{
	File: anthropic.File(strings.NewReader("my file contents"), "custom-name.json", "application/json"),
})
```

**Step 4: Read the ID.** After checking `err`, take the uploaded file's identifier from `fileMetadata.ID`.